**Q: I was browsing Anthropic's oncall-kit repo and found a thread called INC-2005 with names, timestamps and a 9% drop in tests. That's a real Anthropic outage writeup, right?**

No, it is invented. The On-Call Kit (GitHub repository anthropics/oncall-kit) includes fictional incident threads as test fixtures, and `test-fixtures/corpus/threads/INC-2005.md` is one of them. Its heading says so directly:

```
# INC-2005 — 2026-05-26 (FICTIONAL — test fixture)
```

The participants (Jordan Lee, Priya Shah and Dan Kovac), the dates such as 2026-05-26 and 05-23, and the figures such as the 9% drop and the 58-minute mark are all made up. Treat the file as sample material for the kit, which is a reference implementation for putting Claude in a team's incident channel, and not as a record of an actual incident.